A logistics developer named Tomás has two headaches. Claude often skips the shipment-tracking function he defined, and when it does call one, his own code throws the call out.

Both problems match the first group of lessons in the Claude Academy course "Tool use with the Messages API", which is titled "Reliable calls" and holds exactly two lessons. "Creating tools that Claude picks" fits the case where his function gets passed over. "Strict tool use: Stop rejecting your own calls" fits the case where his application refuses the calls it receives. Tomás can go to academy.claude.com, open "Tool use with the Messages API", and take those two lessons before moving on to the course's later groups on parallel calls, streaming, Anthropic's tools and costs.